`config.cloud.packages` is the package manager configuration in the `anthropic_beta_environment` data source of the Anthropic Terraform provider (public beta). Six read-only List of String attributes name packages to install, one list per package manager, and a `type` String gives the package configuration type, whose only available value is "packages".

```text
apt    Ubuntu/Debian packages
cargo  Rust packages
gem    Ruby packages
go     Go packages
npm    Node.js packages
pip    Python packages
type   "packages"
```